While reviewing a teammate's design for a recipe assistant, Tomás reads the line "send the cook's question to the AI service." He suspects that the question alone is not everything that gets sent, and he wants the design to list what each call carries.

For Claude on AWS Bedrock (Amazon Bedrock), the application's server makes the request with the Bedrock client, the component that the server uses to call AWS Bedrock. That request includes two things. One is the user message, meaning the text that the person submitted, for example "What can I substitute for buttermilk?" The other is a model ID, which identifies the model that will process the request, like Claude Haiku or Claude Sonnet.

Tomás changes the line to say that the server's Bedrock client sends the user message together with a model ID to AWS Bedrock.